Kwame wrote a small utility that only the Anthropic TypeScript SDK itself needs. He exported it from a new file in `src/lib/` and left it out of the documentation, assuming that an undocumented function is his to rename later.

That assumption is wrong, according to CLAUDE.md in the anthropic-sdk-typescript repository. Anything a user can import without reaching into `src/internal/` or `src/lib/internal/` is public, documented or not. The reason is the package's `exports` map, which exposes every other module. Kwame's utility would be importable by users, and the guide notes that every public name has to be supported from then on. New things therefore start unexported or in `src/internal/`, and they are made public on purpose. He should remove the export or move the file.